A bicycle shop's repair chatbot uses Claude Sonnet 5. The owner wants it to start mentioning the winter tune-up offer, and the developer plans to drop an operator note into the list of chat turns, the way the shop's newer Claude Sonnet 5.5 prototype does.

That plan does not carry over. Mid-conversation system messages, meaning `{"role": "system", ...}` entries inside `messages[]`, are not available on Claude Sonnet 5. For that model, operator instructions belong in the Claude API's top-level `system` field:

```json
"system": [
  {"type": "text", "text": "<shop instructions, including the tune-up offer>", "cache_control": {"type": "ephemeral"}}
]
```

One cost comes with it: top-level `system` precedes the conversation history, so changing it while a chat is under way causes all cached turns to be processed again uncached. The similar names matter here, since Claude Sonnet 5.5 and Claude Sonnet 5.6 both support the feature.